**State of a removed Claude Tag channel**

A removed channel keeps no settings of its own in Claude Tag, so whether Claude is on comes by inheritance, for example from the Slack workspace. The removal leaves that inherited value untouched. With an inherited off, Claude remains off in the channel. With an inherited on, the next mention gets an answer and sets the channel up again under a new ID, without its own settings and without the deleted memory. Removal through the Claude Tag API is a beta capability restricted to Claude Enterprise organizations.